**A second copy of the prompt in Claude Code telemetry**

Anyone who drops or masks `prompt` in Claude Code's OpenTelemetry data has a second field to treat the same way, as of version 2.1.287. Released on October 1, 2026, that version began including a duplicate of `prompt` in the `user_prompt` event, to serve telemetry backends that nest dotted keys. The duplicate is named `prompt_text`, and each existing drop or mask of `prompt` should cover it too.